**Four Risks Weighed in MCP's SEP-991**

SEP-991 is a Model Context Protocol (MCP) proposal, created 2025-07-07 and now Final, that adopted OAuth Client ID Metadata Documents. Under this scheme a client's `client_id` is an HTTPS URL, and the authorization server fetches a JSON document describing the client from that URL. The proposal is a historical record of the accepted design, and the current MCP specification holds the authoritative requirements. Among the risks it examined were these four.

*Distributed denial of service.* An attacker could try to aim a pool of authorization servers at some server outside MCP. The proposal judged this an unattractive attack because the fetch adds no amplification: the bandwidth the attacker spends on a request roughly equals the bandwidth of the request that reaches the target. Each authorization server can also cache fetch results aggressively.

*An immature standard.* The underlying specification, draft-parecki-oauth-client-id-metadata-document-03, was still a draft. Bluesky had implemented it, but it was neither ratified nor widely adopted elsewhere, so it could change and could contain flaws that had not yet surfaced. The stated plan was to follow later drafts and any final standard while keeping breakage low for existing implementations.

*Extra work for clients.* A client has to host a file behind an HTTPS URL, which matters most for local clients that could otherwise be nothing more than a desktop application. The expected cost was low, since the file is static JSON and most known clients already have a webpage.

*Fragmentation.* MCP authorization was already hard to implement fully, and one more branch could leave fewer developers following the specification successfully. The proposal aimed to offset this by giving authorization server and resource server developers a clearer way to trust redirect URIs and less operational overhead.